A skill written for Claude, meaning a folder of task instructions, scripts, and resources, can also be used on another AI platform or tool, provided that it has adopted the same format. Developers who want to add skills support to a platform of their own have a reference SDK in Python available. This portability comes from an open standard published at agentskills.io, the Agent Skills specification.